Sophie builds an agent for booking travel that makes several tool calls in a row. She wants the model's reasoning switched off, yet she would like any brief status notes it writes between steps returned separately.

According to the Claude platform's beta Models API reference, thinking type `between_tools` fits this: thinking is turned off, and any short progress updates the model writes between tool calls come back as thinking blocks.

To see whether her model accepts it, she reads the `between_tools` entry in `BetaThinkingTypes`. That capability is false exactly when a request sending `between_tools` gets a 400 from that model. A true value does not guarantee success, however. The request can still be rejected for another reason, such as an effort level the model does not allow with thinking off, so Sophie checks her effort setting too.